**A Claude call at startup runs before our tracing module**

*Our app sends one Messages request to Claude as soon as it boots, and our OpenTelemetry module registers the provider a bit later. We'd like that boot request traced as well. Is this sequence okay with the Anthropic TypeScript SDK?*

Swap the two steps. The tracer provider has to be registered ahead of the first SDK call that you want traced, and in your app that is the boot request. Run the registration first, then make the call:

```typescript
trace.setGlobalTracerProvider(provider);

const client = new Anthropic();
const message = await client.messages.create({
  model: "claude-opus-5-6",
  max_tokens: 1024,
  messages: [{ role: "user", content: "Hello, Claude" }],
});
```

`trace` is imported from `@opentelemetry/api`, and `provider` is your `TracerProvider` from `@opentelemetry/sdk-trace`.